**Empty prepaid credits or the wrong credential**

Two different situations lead Claude Code to the same error. In the first, the prepaid credits of your Console organization are exhausted. In the second, you intended to work under your subscription, but requests are going out with a Console API key. Either way Claude Code prints `Credit balance too low · Add funds: https://platform.claude.com/settings/billing` or the shorter `Credit balance is too low`.